**Q: Which fields does Claude Science cover, and can it look up data for me?**

Claude Science has a life sciences plugin that includes analysis skills and tools for genomics, single-cell, proteomics, structural biology, cheminformatics and more. It can also retrieve data and background material. Claude Science reads literature and can query 60+ scientific databases, which Anthropic says lets you pull what you need without learning each database. In addition, it can connect natively to domain-specific open models.